**Where `disable_parallel_tool_use` goes in a request**

`disable_parallel_tool_use` belongs inside the `tool_choice` object of a Claude Messages API request. Setting it to `true` switches off parallel tool use, the default under which one response might contain several `tool_use` blocks (tool calls). Combined with the `auto` type, which lets Claude determine whether to call a tool, the limit is at most one call per response. A response with no call at all therefore remains possible.

```json
{
  "tool_choice": { "type": "auto", "disable_parallel_tool_use": true }
}
```